**I keep seeing a "tabular review" skill mentioned for Claude's legal plugins. What does it actually produce, and is it only for deals?**

The `tabular-review` skill belongs to the `corporate-legal` plugin in Anthropic's `anthropics/claude-for-legal` GitHub repository. It turns a pile of documents into a review table with one row per document and one column per data point, and every cell is cited to its source. The skill was built for M&A diligence, and its description gives the example "review these 200 target contracts for change-of-control, assignment, and MAC clauses". It is not limited to deals, though. Any batch review that needs a spreadsheet at the end fits, such as a vendor contract audit or a lease portfolio review.